The first new object has just landed in the Amazon S3 bucket of an auction-listing generator, and the developer's hand is on the switch that sends real sellers to the workspace.

Ten more minutes of waiting are required. Customer-owned storage, offered in the Enterprise Frontier Safeguards (EFS) beta, keeps Sealed Safety Data in the customer's bucket, but Anthropic's servers don't all pick up a storage change at once. The sequence is:

1. Send test requests with no sensitive data until new objects arrive under `slab/` or `safeguards-data/slab/`.
2. Keep to test requests for 10 further minutes, because Sealed Safety Data might still go to Anthropic-managed storage.
3. Contact the Anthropic account team if neither prefix has new objects 4 hours after the change.

If a different workspace already writes to that bucket, new objects prove nothing, so the account team should be asked before real traffic starts.